The `budget_tokens` key, which sets a token budget for thinking in a Claude API request, is either deprecated or removed on newer models. Opus 4.6 and Sonnet 4.6 treat it as deprecated. Opus 4.7 and later, Sonnet 5 and later, and Fable / Mythos 5, 5.1 and 5.2 have removed it, and a request to any of them that includes it receives a 400. In the Anthropic Ruby SDK, all of these models should be given adaptive thinking, `thinking: { type: "adaptive" }`.